A CRM administrator at a real estate firm wants Zoom's contact center to appear inside the customer-records system that her team already uses, tied to the firm's own records. She asks her developer what the host page has to do.

The answer is the Smart Embed Runtime, as described in the Contact Center web reference of the Zoom plugin, a partner-built Claude plugin in the anthropics/knowledge-work-plugins repository. Smart Embed loads in an iframe, a frame that displays one page inside another. The reference gives four steps:

1. Load the Smart Embed iframe.
2. Listen for `message` events from the iframe.
3. Respond to init, search and control requests.
4. Map engagement and contact data to CRM or app entities.

Loading the iframe is only the first step: the host page must also listen and respond. The fourth step is the one that connects Zoom's data to her records.